**Q: If I set `denyWrite: ["/"]` in srt but also put `/work` in `allowWrite`, the more specific path wins and `/work` stays writable, yes?**

No. On Linux and Windows, Anthropic Sandbox Runtime (srt) lets `denyWrite` override `allowWrite` even when the deny entry is at or above the allow entry. With this configuration:

```
allowWrite: ["/", "/work"]
denyWrite: ["/"]
```

`/work` ends up read-only rather than writable. Being deeper in the tree does not rescue an allowed path from a deny that covers it. When debug logging is on through `SRT_DEBUG`, srt prints a warning that names both paths. Because writes are denied by default anyway, a writable `/work` needs only its `allowWrite` entry and no deny above it.